**Q: Could you give me a concrete example of Linked billing from the customer's side? The abstract description isn't clicking for me.**

Picture a customer called Acme. One of Acme's Admins lands on Claude's approval page, approves your app, and gives it a monthly spend cap of $200 USD. The spend cap limits what your app can bill Acme each month, and Acme's Claude organization pays for the usage.

Neither decision is permanent. Acme can later raise or lower the cap, or unlink your app entirely, from its Linked platforms page at https://platform.claude.com/keys/linked-platforms. Both the approval and the later changes happen on Anthropic's pages rather than in your product. Linked billing is in beta on the Claude API, so behavior can change.